**Q: With Linked billing, can any API credential in our Claude organization charge usage to a customer who linked?**

No. Linked billing, a beta feature on the Claude API that lets your customers pay for Claude usage through their own Claude organization, gives that ability to one account per app. Your back end calls the Claude API as a service account, meaning a non-human account inside your Claude organization. In the Claude Console you choose one service account as the operator service account of your OAuth app, which is your product's registration with Anthropic. That operator is the only account able to bill the customers who linked to the app, so other accounts in your organization can't charge usage to them.